A model gateway that forwards the `thinking.block_binding` field and the `thinking-binding-controls-2026-08-01` beta still receives neither from a self-hosted Claude Managed Agents server until you opt in, because the `gateway` default is `false` while the general default is `true`. Opting in is available with `format: anthropic-messages`. The opposite change fits a provider or gateway whose refusal of the field or the beta makes turns fail. Not all refusals do, as the server recovers from some by resending without them. Both changes are made in `inference.thinking_binding`.